The Loopio plugin for Claude has five tools for Loopio projects and their entries:

```
list_projects
create_project
list_project_entries
create_project_entry
update_project_entry
```

Two of them are named for projects and three for project entries. Loopio's Claude Marketplace listing says the plugin lets users coordinate and respond to Projects with Claude. Loopio is an AI-powered RFP (request for proposal) and proposal response platform, and the plugin needs an active Loopio subscription.